The memory-management skill in Anthropic's productivity plugin (repository anthropics/knowledge-work-plugins) gives Claude a recall procedure for questions like "who is X" or "what does X mean." Claude checks CLAUDE.md, its short working-memory file, first. It then checks the `memory/` directory for full detail. When neither place has the answer, the skill supplies the reply Claude is to give: "I don't know what X means yet. Can you tell me?"